Three prerequisites govern the measured search, the broad eval-based comparison of latency changes for a Claude API workload. First, the project has an eval that covers this particular workload. Second, the user wants many changes weighed against each other. Third, a budget for measuring has been approved or is about to be. All three have to hold together. When even one is absent, the right method is the simpler one of trying one change.